**Is a tuned effort setting still right after the upgrade?**

It may not be. A value picked through testing on Claude Opus 5.5 remains valid on Claude Opus 5.6, yet it doesn't stand for the same amount of thinking. The way to choose again is to run real tasks at several of the five levels and compare the results. The suggested starting point for that comparison is the effort level both models use by default, `medium`.